An IT administrator at an engineering firm on a Claude Enterprise plan gets the same ticket three times: staff can't find the option to hand Claude a multi-step task from a browser or a phone. The feature they want is Claude Cowork, in which Claude works through the steps toward an outcome the user describes. On Team and Enterprise plans, running Cowork on the web and on mobile depends on a setting called **Cowork in the cloud**. Enterprise plans have it off by default, which fits these tickets. While it's off for a given user, the **Chat** and **Cowork** options are hidden from that person's message box on web and mobile, so **Cowork in the cloud** is the setting for the administrator to check.